A parking-app developer writes a bootstrap script that configures Claude in each city's Slack channel. He leaves a placeholder for a last step that would block hand edits, plus a check that the block is active, and can't find an endpoint for either.

None exists. The block is Claude Tag read-only mode, which makes claude.ai and Slack refuse most manual changes to Claude Tag, and no Claude Tag API endpoint reads or changes it. Turning it on, checking it and turning it off are all done by an organization owner in claude.ai. The setting is **API / Terraform read-only mode**, on the **Advanced** tab of Claude Tag's **Slack** page:

https://claude.ai/admin-settings/claude-tag/channels/slack?scopeTab=advanced

He replaces the placeholder with a request to an owner. The Claude Tag API is in beta and open to Claude Enterprise organizations only.